**Design note: an archive fed by the Compliance API content endpoints**

This note describes what an archive built on the Claude Compliance API can hold and how its records should be labeled.

**Scope.** The content endpoints cover chats, files, projects, project attachments, and local and remote session transcripts, and they serve only Claude Enterprise data. Administrative and resource events across the organization come from a separate surface, the Activity Feed.

**Timing.** Content has to be exported while it still exists. Once the organization's retention policy removes content, or a caller hard-deletes it through the Compliance API, the API cannot supply it. User deletion has a similar effect, with different traces. A chat deleted in claude.ai remains listed with a `deleted_at` value but without content. A deleted remote (cloud) session disappears from the list, and its messages endpoint answers 404. The archive therefore can't learn about deleted remote sessions from a later listing.

**Fidelity.** The archive should not assume that an attachment is the file the user uploaded. If claude.ai kept a chat attachment as extracted text, which happens with some PDF, Word, and PowerPoint uploads, the file content endpoint delivers the extracted text and the original is unavailable through the API.

**Provenance.** To support chain of custody, exported records are stored with this metadata:

| Metadata | What it records |
| --- | --- |
| Source endpoint | The endpoint that returned the record |
| Query parameters | The parameters sent with the request |
| Run timestamp | When the export ran |
| Content hash | A hash of each individual record |